To influence how much Claude Fable 5 thinks, a developer on the Claude API uses the effort parameter, which is `high` when left unset. Claude Fable 5 then chooses the amount of thinking itself, guided by that setting. This behavior is called adaptive thinking, and for Claude Fable 5 it is listed as always on. Earlier Claude models offered a manual alternative built on `budget_tokens`, and the name for that mode is extended thinking.